Leo maintains a server library and has finished outlining a change he wants in the Model Context Protocol (MCP). He is stuck on something small: proposal files have a number in their name, and he has none. He considers taking the highest existing number and adding one.

Guessing is not needed. Under SEP-1850, accepted on 2025-11-28, the author of a SEP (an MCP proposal) drafts it with `0000` as a placeholder number:

```
seps/0000-{slug}.md
```

With an example slug, Leo's file could be `seps/0000-my-proposal.md` in the MCP specification repository. His next step is to open a pull request that contains the draft SEP and any supporting materials. The placeholder exists because the real SEP number is always the number of the pull request that introduces the file, and that number is known only after the pull request has been opened.